**Beta versus non-beta in safeguards and tracing for Claude on Google Cloud**

Falling back after a classifier refusal, on the client side or the server side, relies on a beta feature, and fallback credit is beta as well. The Safety Cases API and Enterprise Frontier Safeguards for customer traffic are in beta along with their parent, Enterprise Frontier Safeguards. Classifier refusals themselves have no beta label, and neither do streaming refusals, SDK middleware, data residency, or API and SDK tracing with OpenTelemetry. These statuses hold for Claude Models on Google Cloud (Anthropic managed), where Anthropic operates the API and Google Cloud handles access and billing.